**A reminder at the bottom of the screen about a switched model**

Kwame, who works on network tooling, sent a message in Claude Code that was flagged, and his session moved to a different model. An hour later a line about it still sits at the bottom of his screen. He has sent several ordinary prompts and expected it to fade.

The line is meant to persist. Claude Code 2.1.332 (November 25, 2026) added a footer line that stays while a flagged message has the session on a different model. It keeps the switch visible, so that Kwame doesn't go on working under the belief that his original model is still in use.

It remains until he picks a model with `/model`. Kwame types `/model`, chooses the one he wants for the rest of the session, and the footer line goes away.